**My output stopped well short of `max_tokens` with `model_context_window_exceeded`. Do I have to throw it away?**

No. In the Claude Messages API, this stop reason means generation reached the model's context window limit before it reached your `max_tokens` value. The response is still valid, but the window limited it, so treat it as truncated. The benefit of this behavior is that you can ask for the maximum possible tokens without knowing the exact size of your input. In Python:

```python
if response.stop_reason == "model_context_window_exceeded":
    print("Response reached model's context window limit")
```

Claude 4.5 and later models can return this value directly, while earlier models need the `model-context-window-exceeded-2025-08-26` beta header.